Reachability is the first thing to check when telling Anthropic how to get an OIDC provider's signing keys for Workload Identity Federation on Claude Platform. A provider cut off from the public internet needs its keys uploaded in a `keys` array, which is type `inline`. A provider whose issuer URL serves `/.well-known/openid-configuration` fits type `discovery`. To name a JWKS endpoint yourself, put its address in a `url` field under type `explicit_url`. All three are values of the federation issuer's `jwks` field in the Admin API, a discriminated union keyed on `type`.